**The Claude Science plugin**

The **Claude Science** plugin is one plugin among the set that makes up Claude Science in Claude, and it belongs to **Claude Science: Research and analysis**. It runs code on your data. Beyond that, it finds and checks papers, makes figures, and reads long PDFs. It also downloads public datasets from Zenodo and finds US federal funding opportunities on Grants.gov.